**For capacity planning, can I add our Priority Tier tokens on top of our normal rate limits to get total throughput?**

Don't add them. On the Claude API, a request assigned to Priority Tier draws from two places at once: the Priority Tier capacity and the regular rate limits. Priority traffic is therefore still bound by those limits, and if serving a request would exceed them, the request is declined, whatever priority capacity remains. What Priority Tier changes is ordering, because those requests are prioritized over all others. Plan throughput with the regular rate limits as a ceiling that applies to priority calls too. Priority Tier is usable only under an existing commitment, through its contract end date, and service tiers are legacy.